`model_breakdown` is an array inside each record of the Claude Code Usage Report, returned by the beta Claude API endpoint `GET /v1/organizations/usage_report/claude_code`. It reports token usage and estimated cost by AI model, with one entry for each model used. A single record can therefore list more than one model. In the example response, the daily record for `user@example.com` has one entry for `claude-opus-5-5` and a second entry for `claude-sonnet-5-5`.